A `PreToolUse` hook in Claude Code that is a prompt hook or an agent hook is subject to a 4,000,000-character limit. Once over it, the hook doesn't run, and a message with `more than 4,000,000 characters` reports this. The consequence is that a tool call Claude makes directly isn't blocked. A command hook has no such limit, so it is the hook type to switch to in this situation.